**Runbook: opening, filling and archiving a vault for Claude Managed Agents in Go**

Use these steps when an agent declares an MCP server that needs OAuth. The agent lists only the server's name and URL. The credential lives in a vault, a credential store managed through `client.Beta.Vaults`.

**Step 1. Open the vault.** Give it a display name, and use `Metadata`, a `map[string]string`, for values such as your own user ID.

```go
vault, err := client.Beta.Vaults.New(ctx, anthropic.BetaVaultNewParams{
    DisplayName: "Bruno",
    Metadata:    map[string]string{"external_user_id": "usr_def456"},
})
```

**Step 2. Describe how the token refreshes.** `BetaManagedAgentsMCPOAuthRefreshParams` holds the token endpoint, client ID, scope and refresh token. The client secret is nested under `TokenEndpointAuth`.

```go
refresh := anthropic.BetaManagedAgentsMCPOAuthRefreshParams{
    TokenEndpoint: "https://slack.com/api/oauth.v2.access",
    ClientID:      "1234567890.0987654321",
    Scope:         anthropic.String("channels:read chat:write"),
    RefreshToken:  "xoxe-1-...",
    TokenEndpointAuth: anthropic.BetaManagedAgentsMCPOAuthRefreshParamsTokenEndpointAuthUnion{
        OfClientSecretPost: &anthropic.BetaManagedAgentsTokenEndpointAuthPostParam{
            ClientSecret: "abc123...",
        },
    },
}
```

**Step 3. Add the credential.** Pass the vault ID as the argument after `ctx`, and set `MCPServerURL` to the server that the token is for.

```go
credential, err := client.Beta.Vaults.Credentials.New(ctx, vault.ID, anthropic.BetaVaultCredentialNewParams{
    DisplayName: anthropic.String("Bruno's Slack"),
    Auth: anthropic.BetaVaultCredentialNewParamsAuthUnion{
        OfMCPOAuth: &anthropic.BetaManagedAgentsMCPOAuthCreateParams{
            MCPServerURL: "https://mcp.slack.com/mcp",
            AccessToken:  "xoxp-...",
            ExpiresAt:    anthropic.Time(time.Date(2026, time.April, 15, 0, 0, 0, 0, time.UTC)),
            Refresh:      refresh,
        },
    },
})
```

Keep `credential.ID`, because a later rotation addresses the credential by that ID.

**Step 4. Attach the vault.** When you create a session, set `VaultIDs: []string{vault.ID}` in `anthropic.BetaSessionNewParams`.

**Step 5. Archive the vault when you are done with it.**

```go
_, err = client.Beta.Vaults.Archive(ctx, vault.ID, anthropic.BetaVaultArchiveParams{})
```

Check `err` after every call.